Midway through an overnight grading job, Aisha finds one row logged with an error although the grader's text looks perfectly readable. Her script feeds a Claude judge's verdict into a strict XML parser, and that step can break. The recorded run of the Claude Cookbook guide "Retrieval augmented generation" (July 2, 2024), with Claude 3.5 Sonnet as judge, hit it on question 13:

```
ERROR:root:XML parsing error: mismatched tag: line 9, column 2
```

That question was about combining XML tags with chain-of-thought prompting. The judge's `<explanation>` quoted literal tags such as `<thinking>` and `<answer>` without closing them, so the verdict was no longer well-formed XML, even though `<is_correct>false</is_correct>` was present in the output. Aisha should expect this whenever her questions discuss markup, and check logged parse errors against the raw verdict text before trusting those rows.